A protocol writer on an NIH-funded Phase 2 or 3 trial run under an IND (Investigational New Drug) or IDE (Investigational Device Exemption) application needs set places to cover stored samples, study leadership and safety monitoring. Those topics fall under "Future Use of Stored Specimens and Data" (10.1.4), "Key Roles and Study Governance" (10.1.5) and "Safety Oversight" (10.1.6) in FDA-Clinical-Protocol-Template.md, the template bundled with the clinical-trial-protocol skill in Anthropic's anthropics/healthcare repository on GitHub.